`type_uid` is calculated as `class_uid * 100 + activity_id` on every Open Cybersecurity Schema Framework (OCSF) event mapped from an Anthropic Compliance API Security posture activity. Class `3004` with activity `1` therefore yields `300401`. Three further attributes also come from no activity field and never vary: `metadata.version` is `1.6.0`, `metadata.product.vendor_name` is `Anthropic`, and `metadata.product.name` is `Compliance API`.

```json
{
  "class_uid": 3004,
  "activity_id": 1,
  "type_uid": 300401,
  "metadata": {
    "version": "1.6.0",
    "product": { "vendor_name": "Anthropic", "name": "Compliance API" }
  }
}
```